**I entered `https://identity.anthropic.com` as the issuer for Claude sign-in, with no path. Close enough? And what's the key URL?**

The path is part of the value. For signing in with Claude (beta), the discovery document gives these two fields:

| Field | Value |
| --- | --- |
| `issuer` | `https://identity.anthropic.com/users` |
| `jwks_uri` | `https://identity.anthropic.com/users/jwks.json` |

Add `/users` to your issuer setting. The `jwks_uri` is the location of the key set with the keys that sign ID tokens. Have your app fetch the signing keys from that URL, and don't hardcode copies of them in source code or configuration.